Rolling back self-hosted Claude Managed Agents after an upgrade might require restoring the database, because the upgrade's migration, a schema change, can't be undone. A backup run that printed an error won't serve that purpose. Don't continue the upgrade in that case: correct whatever went wrong and take the dump again, under a file name that isn't in use, since `age` overwrites existing files. To confirm that a clean-looking dump really loads, there is an optional step, testing the backup.